**I assumed the numbers I'd get from the AngelList plugin in Claude would be quarter-end figures, like most fund reporting. Is that right?**

Not according to AngelList. Its listing in the Claude marketplace says AngelList MCP, which the plugin is built on, is "backed by financials that refresh daily instead of once a quarter." The benefit AngelList claims is that investment decisions get made on current numbers. Note the cadence that is promised: the listing states a daily refresh, so that is the freshness to expect when you ask about capital accounts or distributions. The daily refresh is AngelList's own description of its product.